**Q: A colleague told me Anthropic's investment-firm guide covers only reconciliation for the ops team. Is that right?**

No. "The AI Investment Firm", Anthropic's guide, calls reconciliation the usual starting point, but it lists four main use cases for middle-office operations:

1. Reconciling positions and investigating breaks (items that fail to match).
2. Handing shared-inbox triage to an agent.
3. Checking reports, notices and confirms against the firm's records.
4. Briefing the team before market open.

The second has an agent sorting and routing requests in the operations team's shared mailboxes. In the third and fourth, Claude compares documents such as broker statements against internal numbers and drafts a one-page morning brief.